A size estimate for a user segment is included only if there is data for it. The other items in a segment or persona write-up are a name with a description, the group's key characteristics and behaviors, and the needs and pain points unique to it. This format applies when research shows distinct segments, and it is specified by the synthesize-research skill in the product-management plugin from anthropics/knowledge-work-plugins.